A glance at `inputSchema` tells which helper a tool definition in the Anthropic TypeScript SDK belongs to. An object literal with `type: "object"`, `properties`, and `required` is JSON Schema and goes with `betaTool()`, which leaves runtime validation to the tool's own code. A `z.object({...})` value is a Zod schema and goes with `betaZodTool()`, which needs Zod 3.25.0 or later. The other three fields, `name`, `description`, and `run`, appear in both, and either kind of tool can be handed to the beta tool runner that executes Claude's tool calls.